With a translation due by evening, Elena finds that Claude won't take more messages on her paid plan for now. Paid Claude plans have two kinds of usage limit: a session limit that resets every five hours and weekly limits that reset once a week. (Verified Ultra accounts don't have the five-hour limit.) Whichever one she has reached, she can wait for it to reset or upgrade her plan. Settings > Usage shows the time remaining under Current session and her next weekly reset time, which tells her whether waiting fits the deadline. If it doesn't, an upgrade helps immediately, because the new plan's limits apply right away. There is also a third possibility: with usage credits enabled, work continues on those credits instead of stopping.